**How a small organization narrows the field**

Realistic wins for a small organization lie in set-aside solicitations, according to Anthropic's grant-rfp-writer skill, and certifications are what shrink the eligible universe to a size in which such an organization can compete. WOSB or EDWOSB, HUBZone and minority-owned status are among the certifications it lists. For that reason the skill, which ships in the Small Business plugin, ranks certifications as the field with the highest leverage in the organization profile it builds for each applicant.